Taking over the backend of a drone-based roof-inspection service, an engineer opens the infrastructure notes and sees IDs beginning `svac_`, `fdis_` and `fdrl_`. He has to manage these from code and doesn't know what they are.

They are the three Admin API resources behind Workload Identity Federation in a Claude Console organization:

- `svac_...` is a service account, a non-human identity. Federation tokens and service account keys act as it.
- `fdis_...` is a federation issuer, a registered OIDC identity provider whose tokens may assert workload identity for the organization.
- `fdrl_...` is a federation rule, which maps an issuer's tokens to service accounts and scopes.

All three sets of endpoints accept only an access token with the `org:admin` scope, sent in the `authorization: Bearer` header. A Console Admin API key won't do for them. A user needs the admin role to obtain that token.